**`errors.As` with `*anthropic.Error` in the Claude API Go SDK**

`errors.As(err, &apierr)` succeeds for every error response from the Claude API and fills `apierr`, a variable of type `*anthropic.Error`. That is the Go SDK's only error type, so there are no classes to catch. You narrow the case by comparing values on it: `StatusCode` for an HTTP status and `ErrorCode()` for an error code, which names one specific cause of an error. Every error code has a constant of its own.

```go
var apierr *anthropic.Error
if errors.As(err, &apierr) {
	if apierr.ErrorCode() == anthropic.ErrorCodeEnforcedSpendLimitReached {
		// spend cap reached
	} else if apierr.StatusCode == http.StatusTooManyRequests {
		// any other 429
	}
}
```